A freelance operations consultant keeps getting the same question from clients: what does it look like, step by step, when an AI works inside a team's chat? Written descriptions haven't satisfied them, and he wants something he can watch.

Anthropic's on-demand webinar "How Anthropic works with Claude Tag in Slack" includes a live demo of Claude Tag, the @Claude presence in Slack, working in practice. The demo covers three things. The first is tagging @Claude in a thread. The second is ambient triage. The third is long-running tasks, which Claude Tag hands back when they are done.

The consultant can watch the demo and use those three patterns as the frame when he explains the tool to clients. The session features Cat Wu, Head of Product for Claude Code, and Alexander Bricken, Member of Technical Staff, both at Anthropic.